**Designer here, first time working on an AI product.** The brief for our Claude Managed Agents app says "make the loading screen feel like Claude Code, developers love it." The words "Claude Code" wouldn't appear anywhere. Can I go ahead?

Push back on that brief. The branding rules for partners integrating Claude Managed Agents (in beta) restrict imagery as well as wording. Two kinds of visuals are not allowed: ASCII art (pictures drawn from text characters) that carries Claude Code branding, and visual elements that mimic Claude Code. A loading screen built to resemble Claude Code falls under the second kind even with the name removed. Design it from your own company's branding. For a borderline draft, the Anthropic sales team takes compliance questions at https://www.anthropic.com/contact-sales.